# Code review: pointing an older thinking request at Claude Sonnet 5.5

A pull request updates the model ID in a Python service that calls the Messages API through the Anthropic Python SDK. Only the `model` line changed:

```python
response = client.messages.create(
    model="claude-sonnet-5-5",
    max_tokens=4000,
    temperature=0.2,
    thinking={"type": "enabled", "budget_tokens": 1024},
    messages=[{"role": "user", "content": "Explain quantum computing."}],
)
```

**Comment on `thinking` (blocking).** Claude Sonnet 5.5 will refuse this line with a 400 error of type `invalid_request_error`. Pairing `"type": "enabled"` with `budget_tokens` is the legacy way of configuring extended thinking (Claude's reasoning before it answers), where the developer set a manual token budget. For current models, Claude Sonnet 5.5 among them, the only accepted thinking type is `{"type": "adaptive"}`, under which the model chooses how much to reason per request.

**Comment on `temperature` (blocking).** Correcting the thinking config alone would still leave a failing call. Claude Sonnet 5.5 turns away a non-default `temperature` just as it turns away the budget form, and the same goes for non-default `top_p` and `top_k`. The restriction holds with or without thinking, so the parameter should be deleted.

**Comment on depth control.** The replacement for a budget is the effort setting, passed as `output_config={"effort": ...}`. Begin at the default, `"high"`. Move to `"medium"` or `"low"` if latency and cost matter more than depth, and use `"xhigh"` or `"max"` for the hardest problems.

**Suggested change:**

```python
response = client.messages.create(
    model="claude-sonnet-5-5",
    max_tokens=4000,
    thinking={"type": "adaptive"},
    output_config={"effort": "high"},
    messages=[{"role": "user", "content": "Explain quantum computing."}],
)
```